`basicdocs-merge-pdf` is the component of the Basic Docs plugin, listed on the Claude marketplace, that covers merging PDFs on basicdocs.app/merge-pdf. According to the listing, the files are joined in the order the person chooses, the joining happens in the person's browser, and the files are never uploaded. The component is meant for use when a person asks how to merge, combine or join PDFs.